**The "Tool use with Claude" module**

"Tool use with Claude" is the fourth module of "Building with the Claude API" on Claude Academy. Following Introducing tool use and Project overview, its lessons are Tool functions, Tool schemas, Handling message blocks, Sending tool results, Multi-turn conversations with tools, Implementing multiple turns, Using multiple tools, Fine grained tool calling, The text edit tool, and The web search tool. The module's quiz is quiz 4 of 8 in the course.